**Microsoft Ads Skills by PaidSync.ai: which skills ship with it?**

Six skills come with the Microsoft Ads Skills by PaidSync.ai plugin, all for Microsoft Advertising (Bing Ads):

- `microsoft-ads-audit` audits an account end to end.
- `microsoft-campaign-build` plans a Search campaign from a short brief.
- `microsoft-google-import-check` plans and checks a Google Ads import.
- `microsoft-results-recap` writes a plain-words summary of a week or month of results.
- `microsoft-search-terms-waste` finds wasted spend in an account.
- `microsoft-uet-conversion-check` checks conversion tracking, including the UET tag.

Alongside these six, the plugin bundles the PaidSync connector, which connects to `mcp.paidsync.ai`. The connector is listed as a separate item and does not count as a seventh skill.